When the data Claude should look at is an MCP resource and not a path on disk, Claude Code lets you name it inline in a message. A request like "Show me the data from @github:repos/owner/repo/issues" does this. The mechanism is the same `@` reference used for single files and for directories, with an MCP resource written after the symbol.